**`slack_grid_channel.slack` under `items.sources`**

`slack_grid_channel.slack` is a nested object under `items.sources`, the part of the Anthropic Terraform provider's `anthropic_beta_claude_tag_slack_channels` data source that names the settings level behind each channel setting. The object has two read-only strings. `channel_id` is Slack's identifier for the channel and starts with `C` or `G`, such as `C0456EFGH`. `workspace_id` is Slack's identifier for the workspace the channel is in and starts with `T`, such as `T0123ABCD`.

```
items.sources.environment_id.slack_grid_channel.slack.channel_id
items.sources.environment_id.slack_grid_channel.slack.workspace_id
```